**Claude web search: the announcement**

Claude web search is the feature that lets Anthropic's Claude look things up on the internet during a conversation. Anthropic announced it on March 20, 2025, in a post titled "Claude can now search the web." The stated aim was to have Claude provide more up-to-date and relevant responses. At that launch, the feature was used in conversations with Claude 3.7 Sonnet.